**Reading a Pareto frontier of agent cost and quality**

A Pareto frontier shows, for any spending level, the best mean pass rate available at that cost or less. A configuration is dominated when a frontier configuration is cheaper and scores at least as well, so the extra money buys no higher score. The Claude Cookbook notebook "Cost Optimization on the Claude API" (August 9, 2026) charts an insurance-claims agent this way, using a ten-claim eval and naming models by family.

Each configuration first becomes one point, with its pass count `m` and its cost per 10,000 tasks `c` averaged over its trials. The notebook's Python then walks the points from cheapest to costliest and flags those that lift the best mean pass so far:

```python
best = -1
for p in sorted(pts, key=lambda p: p["c"]):
    p["front"], best = p["m"] > best, max(best, p["m"])
```

Three configurations from the saved run illustrate the rule. The baseline, Opus at high effort with no prompt caching, passed 10/10 at $0.2906 per task, or $2,906 per 10,000. Enabling prompt caching, which reuses tokens on later turns, brought the same Opus setup to about $0.15 per task ($1,498 and $1,512 per 10,000) with 10/10 in both trials. Sonnet at medium effort with auto caching also passed 10/10, at about $0.05 per task ($494 to $500 per 10,000), the lowest cost of any perfect score in the model and effort sweep.

The loop reaches Sonnet at medium effort before either Opus point and sets `best` to 10. Neither Opus point can exceed that, so both are dominated, even though caching roughly halved the Opus cost. Agent loops are nondeterministic, and other runs may place the points differently.